An authorization server that answers with a redirect, or takes much longer than 10 seconds to respond, won't work with Claude Tag's federated agent access as it currently behaves (this may change). Redirects aren't followed, and the whole call has a window of roughly 10 seconds. The server should expect a `POST` with a form-encoded body at its token endpoint. That call is the token exchange.